**Q: I've been avoiding the `"updates"` thinking display because I assumed it dumps the model's chain of thought in front of users. Doesn't it?**

No. On Claude Opus 5.6, this setting leaves the model's reasoning hidden:

```text
thinking: {"type": "adaptive", "display": "updates"}
```

It requires the `thinking-display-updates-2026-08-18` beta on the Claude API. What changes is the content of progress-update `thinking` blocks. Those blocks carry status updates longer than a sentence or two, and they arrive empty by default. With `display` set to `"updates"`, each one holds a summary of its update.

That makes the text in these blocks suitable for a status display. Render each `thinking` block that has text next to the `text` blocks, where the plan and most short updates appear.